**Q: What's the naming scheme for the color variables in Claude MCP Apps? I keep guessing names like "error" and "muted."**

Neither of those names is in the set. The color tokens, CSS custom properties that an MCP App receives from the host client, include three families with identical variants: `color-background-*`, `color-text-*`, and `color-border-*`. Each comes in ten variants: `primary`, `secondary`, `tertiary`, `inverse`, `ghost`, `info`, `danger`, `success`, `warning`, and `disabled`. Join a family and a variant to get a name such as `color-background-primary` or `color-text-danger`.

```css
.alert {
  background: var(--color-background-danger);
  color: var(--color-text-danger);
  border-color: var(--color-border-danger);
}
```

The fourth family, `color-ring-*`, has only seven variants.